**I listed my server under `mcp_servers` on a Claude Managed Agents agent and figured that was the whole setup. Do I need anything in `tools` too, and would it replace the standard toolset?**

Yes, add an `mcp_toolset` entry, which is how the agent gets that MCP server's tools. Its `mcp_server_name` matches the `name` you declared. It can share the list with `agent_toolset_20260401`, so you keep both. In Python (beta):

```python
agent = client.beta.agents.create(
    name="MCP Agent",
    model="claude-opus-5-6",
    mcp_servers=[
        {"type": "url", "name": "my-tools", "url": "https://my-mcp-server.example.com/sse"},
    ],
    tools=[
        {
            "type": "agent_toolset_20260401",
            "default_config": {"enabled": True, "permission_policy": {"type": "auto"}},
            "configs": [
                {"name": "web_fetch", "enabled": False},
                {"name": "web_search", "enabled": False},
            ],
        },
        {"type": "mcp_toolset", "mcp_server_name": "my-tools"},
    ],
)
```

Note that `my-tools` appears twice, spelled identically.